**I want a program that sits in a Zoom call with no window and captures the audio. Am I right that the Windows Meeting SDK is meant for that sort of thing?**

You are. The `zoom-meeting-sdk-windows` skill, in the partner-built Zoom plugin of Anthropic's knowledge-work-plugins repository, says the Zoom Meeting SDK for Windows is designed for four uses:

- Desktop applications: native Windows apps with full UI control.
- Headless bots, which join meetings without a UI.
- Raw media access, to capture or send audio and video streams.
- Recording meetings, locally or to the cloud.

Your program combines the second and third of these: a headless bot that uses raw media access to capture the audio stream.